**Should I merge the two assistant responses into one?**

*Claude used `web_fetch` and my `run_command` tool in the same turn, so I got two responses from the Claude API. It feels like one turn, and I was going to splice them together before the user's next message.*

Leave them separate and in the order they happened. A turn that mixes a server tool (run by Anthropic) with a client tool (run by you) is accumulated like any other tool-use exchange: the first response as an `assistant` message, then your user message of `tool_result` blocks, then the second response as another `assistant` message. In Python, with `response` and `continuation` as the two replies:

```python
messages = [
    *messages,
    {"role": "assistant", "content": response.content},
    {"role": "user", "content": tool_results},
    {"role": "assistant", "content": continuation.content},
]
```

Send the whole exchange on later requests.